A researcher comparing four dense technical papers through the Claude API could type the comparison question first and paste the papers underneath. Reversing that order is the better choice. With the papers on top and the question as the closing text, tests found quality gains reaching as high as 30 percent, and complex, multidocument inputs like this one are where the effect stands out. The practice, placing the query at the end, is part of long context prompting for inputs of 20k+ tokens.